When an admin switches off direct messages to Claude in Slack, group DMs are switched off along with them. A member who needs an answer can take the question to a channel, or can talk to the admin about enabling direct messages. Claude Tag signals this situation in a group DM with the reply "Your Claude admin has disabled sending direct messages to Claude."